# How to act as sponsor for an MCP SEP

A working group or the Core Maintainers of the Model Context Protocol (MCP) sponsor a Specification Enhancement Proposal (SEP), the design document for a proposed change. The sponsor is the Maintainer or Core Maintainer named to act for that group. If that is you, you own the SEP's status, its labels and the tracking of its implementation.

1. **Make sure a pull request exists.** When the author cannot open pull requests on the specification repository, you or one of the working group's leads opens it and names the author. The SEP takes its number from that pull request in the usual way.
2. **Set `draft`.** This value says that the SEP has a sponsor and a pull request ready for review. Informal review takes place in the PR comments.
3. **Review the proposal.** Read it and request changes where needed.
4. **Set `in-review`.** Do this when the SEP is ready, after verifying that the sponsorship decision and prior discussion are linked in the pull request description. The status covers the time in the SEP review queue or on the Core Maintainer agenda for formal review.
5. **Bring it to the Core Maintainers.** Present it together with the author.
6. **Record the decision.** Once the Core Maintainers have decided, set `accepted` if they approved it or `rejected` if they declined it. An accepted SEP still awaits its specification text, reference implementation and conformance work.
7. **Verify the Final artifacts.** Check that they are complete before you set `final`.

Responsibility for moving the SEP forward is shared among you, the sponsoring group and the author.